**Q: I'm mocking four things with launch-your-agent: ticket creation, a call to my own backend, calendar events and CRM notes. What does each template insist on? I'm guessing the backend one defaults to POST.**

Your guess is correct. In the template mock schemas of Anthropic's launch-your-agent skill for Claude Managed Agents, `webhook.post` requires `url` and `json_body`, and its `method` is POST, PUT or PATCH with POST as the default. The other three work as follows:

- `issue.create` requires `title` and `description_markdown`; its `priority` is urgent, high, medium or low.
- `calendar.create_event` requires `title`, `start_iso` and `end_iso`, with times in ISO 8601 with timezone.
- `crm.create_note` requires `entity` (a company/contact name or CRM ID) and `note_markdown`.

The skill expects these trimmed templates to be extended to match your real systems.